Claude Models on Google Cloud (Anthropic managed) and Claude Models on Google Cloud (Google managed) are the two ways to build with Claude on Google Cloud, as Anthropic set them out on October 22, 2026. In the Anthropic managed offering, Anthropic operates the service and acts as the data processor. In the Google managed offering, Google is the data processor.